A senior M&A counsel has two needs on a large transaction. The executives, the deal lead and the working group each want a briefing pitched to them, and her company already uses a contract extraction product whose results she wants checked.

The M&A module of Anthropic's Corporate Counsel Plugin (`corporate-legal`, claude-for-legal repository) includes a skill for each need. The deal-team-summary skill produces tiered briefs for three audiences: exec, deal lead and working team. The ai-tool-handoff skill provides Luminance/Kira integration, combining bulk extraction with a QA (quality assurance) layer. The handoff is optional: if her practice profile at `~/.claude/plugins/config/claude-for-legal/corporate-legal/CLAUDE.md` says no tool, all extraction runs through the direct skill. The briefs remain drafts for attorney review.